**Strict versus lenient grading**

The two ways a grading agent can err are not equally expensive. Excess strictness means the writer agent goes around the revision loop once more. Excess leniency ends the process and leaves the flawed deliverable standing. For that reason a pass should depend on tangible proof, such as a file:line reference, a formula that was traced or a page that was fetched. In Claude Managed Agents (beta), you put this evidence requirement into the Outcomes rubric so that the grader earns its satisfied verdict.